**Where `role: "system"` sits in `messages`**

A `role: "system"` message, used to give an operator instruction mid-conversation on a Claude model that accepts system messages, goes right after the newest user message. A user message that carries tool results qualifies, so an agent can insert an instruction between tool rounds. If the last entry in `messages` is Claude's turn, there's no valid position yet, and the instruction waits until the next user message has been added. The Claude API returns a 400 error for a request that breaks the system message placement rules.